**`stream`**

`stream` is an optional boolean in Claude API message creation parameters that controls whether the response arrives incrementally as server-sent events. With `stream` set to `true`, the SDKs return a raw event stream. For the TypeScript, Python and Ruby SDKs, `messages.stream()` is the recommended approach, because it sets `stream` itself and accumulates the events into the final message.